**Q: So in the last phase of How We Claude Code they build the bill-splitting app from the spec, right?**

No, phase 3 switches to a different app. The bill-splitting product is the subject of phases 1 and 2 of Anthropic's How We Claude Code workshop, where it is specified and then explored visually. Phase 3, in the `phase-3-verify/` folder, is a separate todo app built with Vite and React. Its purpose is to demonstrate a verifiable component architecture, in which an agent or CI can observe the app's components at runtime. Unlike the two earlier phases, which ship as prompts only, the todo app is provided fully built in the anthropics/cwc-workshops repository.